A valuation specialist sees that a company's profit jumped in the year it sold a warehouse, then dropped in the year it wrote down some equipment. She wants earnings that reflect operations. The datapack-builder skill in Anthropic's financial-services GitHub repository, within the investment-banking plugin, handles both events under asset sales or impairments.

Gains and losses on asset sales are excluded from operating EBITDA (earnings before interest, taxes, depreciation and amortization), so the warehouse gain comes out. Impairment charges, which are write-downs of an asset's value, are removed if they are truly non-recurring. The data pack must document which assets were sold or impaired and why. One further step applies when the assets generated operating income: revenue is adjusted as well.